**When a leftover schema error stops Claude Code from starting**

For a managed settings file, MDM profile, registry value or server-managed payload, a value that is still invalid after entry repairs is dropped or fails closed. One case is harsher: the remaining violation counts as a failure of the entire run that produced the settings, and Claude Code won't start, the same result as a non-zero exit from that program. This applies to settings computed at startup by a helper executable, that is, the `managedSettings` object emitted by a `policyHelper`.